**Where does Claude's answer show up after an `@claude` mention?**

*I assumed I'd have to dig Claude's response out of the GitHub Actions logs. We run the Claude Code GitHub Action through Microsoft Foundry, if that matters.*

Look at the thread where you asked. When an `@claude` mention in an issue comment or pull request comment triggers the Claude Code GitHub Action (`anthropics/claude-code-action`), Claude posts its reply as a comment on that same issue or pull request. The repository's Actions tab is where you follow the run while it executes, but the response itself arrives in the conversation. Your provider doesn't alter this: setups on Amazon Bedrock, Google Cloud's Agent Platform and Microsoft Foundry all reply on the originating issue or pull request.